Daniel has just moved from a finance role into his company's corporate development group. Browsing the Claude marketplace, he sees a plugin for a product his new colleagues mention often, and he wants to know what kind of thing that product is and how widely it is used.

The Datasite listing in the Claude marketplace answers both questions in one phrase. It calls the Datasite virtual data room "the secure workspace where thousands of M&A deals are facilitated annually." M&A means mergers and acquisitions. The description of the workspace as secure and the count of thousands of deals a year are the listing's own claims, and it gives no more exact figure. The plugin on that page connects Claude to a user's Datasite data room, so it is the piece that brings this workspace within reach of Claude.